How long does the transcript of a Claude Managed Agents (beta) session last, for instance one that worked on a mounted GitHub repository? It stays until you delete it, since sessions are stateful resources. Claude Managed Agents is not eligible for zero data retention, abbreviated ZDR. One case is carved out from that rule: self-hosted Managed Agents under Legacy ZDR.